Type B assumptions, as defined by the Risk Assessment and Assumption Analysis skill in Anthropic's Bio-Research plugin, concern technical capability: whether technology can do what a project needs. Unlike facts about biology, they can change during the project as methods improve. Examples given are that a specific cell type can be isolated, sequencing will generate high-quality data, an assay has sufficient throughput, computational analysis can distinguish signal from noise, and gene editing will work in the system.